**Q: People keep mentioning a seven-hour Claude Code run at Rakuten. What was it actually doing all that time, and was an engineer coding alongside it?**

It was implementing a specific activation vector extraction method in vLLM, an open-source library with 12.5 million lines of code in multiple programming languages. Kenta Naruse, a Machine Learning Engineer at Rakuten, set the task as a test of Claude Code's capabilities. According to Anthropic's Rakuten case study, Claude Code finished the entire job in seven hours of autonomous work, in a single run.

Naruse did not code alongside it, though he was not entirely absent. "I didn't write any code during those seven hours," he recalled. "I just provided occasional guidance."